The `env` block of `settings-hipaa.json`, Claude Code's HIPAA settings example in anthropics/claude-code, sends OpenTelemetry metrics and events to the organization's collector with prompt text, response text, tool details, tool content and raw API bodies turned off. It routes traffic through the organization's proxy and turns off error reports, `/feedback`, the feedback survey and `/install-github-app`. In a terminal, managed `env` values overwrite the shell. When Claude Desktop or a runner starts the session, its launch environment takes precedence.